**A tool-name filter that returns zero hits**

Filtering a Claude Science transcript by connector name yields nothing even when connectors (MCP servers) were used. In the Claude Enterprise Compliance API, those calls are visible as code, such as `host.mcp("<server>", "<tool>", ...)`, inside a parsed tool `input`. Long code is cut at 10,000 bytes by default, possibly ahead of the call, unless the request passes `tool_use_input_max_bytes=-1`. Anything the connector returned but the code never printed is missing from the `tool_result`. The blocks to inspect belong to the tool that runs this code, `repl`.